A bookkeeper serves two clients, a parts distributor and a yoga studio, each on different accounting software, and wants to know what a cash forecast can read from each. Suppose the distributor uses NetSuite and the studio uses Xero. The cash-flow-snapshot skill in Anthropic's small-business plugin lists what both provide. From NetSuite, Claude gets accounts receivable (AR), accounts payable (AP), fixed costs and the cash balance, drawn through reports and SuiteQL. From Xero, it gets aged receivables, bills, bank account balances and the organisation record, which carries the currency and the financial year. Because the skill treats ledgers as peers, whichever one a client has connected supplies the ledger figures for that client's forecast. Both can provide a cash figure, unlike MYOB, which the skill names as the one ledger without an opening balance.